To write a test by hand for Anthropic's official C# SDK, a contributor creates an ordinary xunit class and structures each case in arrange, act and assert steps. The `Xunit` namespace is already imported through a global using. Any asynchronous call into the SDK is passed `TestContext.Current.CancellationToken`. The class has no need for the base type that generated tests use, and the `anthropic-sdk-csharp` conventions say it doesn't inherit that type, which is named `TestBase`.